**Pull request description: stream the contract-drafting job on Claude Opus 5.6**

*Problem.* Long drafts have been ending mid-sentence with `stop_reason` set to `max_tokens`. We sized that limit for the draft text. On the Claude API, however, thinking (Claude's reasoning) and text draw on the same `max_tokens`, and difficult inputs left too little room for the draft. The reasoning is needed here, so the limit goes up.

*Why streaming.* With the larger value, the Python SDK refused to send the call. An SDK can reject a non-streaming request that might take more than 10 minutes, and each SDK has its own threshold. The job now streams and uses the SDK's helper to assemble the final message.

*Timeouts.* Claude Opus 5.6, like Claude Sonnet 5.6, sends each thinking summary after its reasoning has finished. No request option moves it earlier, so the stream has to stay open through the wait. Our proxy was closing these streams while Claude thought. Its timer now resets on every event. Raising the proxy timeout is the other accepted fix.

*Not included.* Operators asked for a sign of activity during the wait. Two options exist, both in beta:

- A streamed estimated token count, which indicates progress while Claude thinks.
- Thinking titles, which say what Claude is working on. They are requested instead of summaries, reach streaming requests only, and are missing on some blocks.

Choosing titles means giving up the summaries that reviewers read today, so that decision is left for a follow-up.